**Typing `jj` for Escape in Claude Code's vim mode**

Vim users who leave insert mode with a two-key sequence like `jj` can map that sequence to Escape in Claude Code. The setting for it is `vimInsertModeRemaps`, introduced with release 2.1.208 (July 14, 2026). Those who substitute a character or a whole line from NORMAL mode got their keys in release 2.1.211 (July 15, 2026), which made `s` and `S` work there as they do in vim.